A prompt or file upload that Claude Code refused, without sending the user's claude.ai login, was reported with a single message in versions earlier than v2.1.315. Later versions use three separate messages, which call for an administrator's fix to the API key helper configuration, a connection check with a restart, or a restart alone. The older single message began with the words `Claude Code didn't send your claude.ai login`.